**Recovering from a truncated accessibility tree**

When a tree read would run past 50,000 characters, the application running Claude's browser use tool trims it and adds a note in the text saying so. That note lets Claude (for example `claude-sonnet-5-5`, a supported model) retry with less scope, either fewer levels or a single subtree:

```json
{ "depth": 5 }
```

A `ref` input is the other way to narrow it. The member involved is `read_page` in `browser_toolset_20260801`. Its neighbor `find` has a count limit instead, returning no more than 20 elements, which the executor likewise applies.